**Q: How do I control which model ID the `fable` alias points to in Claude Code? We're on a third-party provider with its own IDs.**

Set `ANTHROPIC_DEFAULT_FABLE_MODEL` to the model ID you want. The variable does two jobs. First, it is the ID that the `fable` alias resolves to. Second, it is the ID that Claude Code recognizes as a Fable model for automatic model fallback on third-party providers, which is relevant to your setup.

```json
{
  "env": {
    "ANTHROPIC_DEFAULT_FABLE_MODEL": "your-fable-model-id"
  }
}
```

Substitute your provider's ID for the placeholder. Placed under `env` in the project's `.claude/settings.json`, the value applies to everyone working in that project.